**The `purview_sensitivity_labels` field**

`purview_sensitivity_labels` is a field in Compliance API JSON that holds a Microsoft Purview sensitivity label ID. Anthropic's Claude changelog entry of Dec 9, 2026 pictures the field highlighted with a label ID inside it. The field belongs to the beta in which eligible Claude Enterprise organizations can get the labels of Word, Excel, PowerPoint, and PDF files that members upload to a chat or project.